**`system` messages speak for the operator**

A `system` message in the Claude Messages API is treated as coming from the application operator, while a `user` message is treated as coming from the end user. Supported models such as Claude Opus 5.6 follow instructions in user turns too, but the system instruction takes precedence in a conflict. A mid-conversation system message, appended to `messages`, carries that operator priority for facts and constraints that must hold regardless of the user's requests, and it avoids the cache miss caused by editing the top-level `system` field.